A newly hired head of finance at a manufacturer with subsidiaries on several continents found that cash positions, outgoing payments and forecasts lived in separate places, and she wanted to know whether a single system could bring them together. While browsing the Claude marketplace she came across Atlar. Its listing calls it the AI-native treasury platform for finance teams and says it unifies five areas of work: cash management, payments, forecasting, bank reconciliation and investments. The listing also states that the platform spans bank and ERP connections in 100+ countries, where ERP refers to the enterprise resource planning systems that companies use. These descriptions are the listing's own claims. The same page offers an "Add to Claude" option for the Atlar connector.